**I started a cloud session in Claude Desktop's Code tab, and when I open it in the CLI it says "Branch doesn't exist yet." Did my work get lost?**

The message has a mundane cause. In the Claude Desktop app, the Code tab can run a session in the cloud instead of on your own computer, and a cloud session can create Git branches that don't exist on your local machine. When you open that session in the Claude Code CLI, your local repository doesn't have the branch, and "Branch doesn't exist yet" appears. You can resolve it by copying the branch name from the session and fetching that branch into your local repository.